**Effort and thinking as one class of invalidator**

`output_config.effort` and the thinking parameters are treated alike by Claude API prompt caching: changing effort from one request to the next has the same effect as changing thinking settings. Switching thinking on or off between requests invalidates the messages cache, the tier holding conversation history, on every model. That rule is independent of whether a model preserves previous-turn thinking blocks. Claude Opus 5.6, for example, preserves those blocks by default, and a thinking toggle still invalidates its messages cache.